**Q: I'm new to Anthropic's small-business plugin. What do I have to say to get the payroll-prep skill going?**

Ordinary language is enough, because payroll-prep is meant to be used whenever payroll comes up at all. The skill lists example requests including "run payroll," "payroll is due," "check the timecards," "did everyone clock out," "how many hours did the crew put in," "why is payroll so high this week" and "I need to pay the guys Friday." It also has an intended place in a sequence. When an owner is worried about whether payroll clears, payroll-prep is meant to follow the cash-flow-snapshot skill.